**The iq_ prefix in Zoom's classic OAuth scopes**

`iq_` is the prefix used by the Zoom IQ group of classic Zoom OAuth scopes. The scope families that carry it include `iq_account`, `iq_coaching`, `iq_comment` and `iq_conversation`. In the Zoom plugin's scopes reference (anthropics/knowledge-work-plugins), many Zoom IQ APIs are listed twice under a scope, once in a current version and once marked [Deprecated], as with Get conversation comments and Get conversation comments [Deprecated].